Two things end a block when Claude Tag, the Claude app in Slack, says it couldn't finish a turn because your individual extra usage limit or your organization's extra usage limit was reached. One is waiting: the limit resets at the start of the next usage period. The other is asking a claude.ai organization owner for a higher limit, a change the owner makes in the claude.ai admin settings under **Usage**.